Release notes for a budgeting app are drafted by Claude inside the build pipeline. The developer who set this up copied a long-lived secret into the pipeline settings, then used the same secret on her laptop, and now wants a tidier arrangement.

Claude Platform's guidance is to pick a credential by where the code runs. For CI, or for a server with an identity provider, the method is Workload Identity Federation, so the build pipeline should use that. On her own machine, she signs in with the CLI, the `ant` command-line tool.

A Developer API key is the fallback for places where neither of those works, such as a tool that needs a key. Her pipeline and her laptop are each covered by one of the first two methods, so neither calls for a key. A third-party utility that only accepts a pasted key would be the exception.